A community radio station runs a `claude-opus-5-6` agent that schedules songs in a desktop playlist program. Listener messages pop up on the same screen, and a volunteer's helper script pastes whatever the clipboard holds into a shell command that names log files.

Both details are risks under the computer toolset, which is in beta in the Claude Python and TypeScript SDKs. What appears on the screen steers Claude's next action, so a page or a notification can attempt to make Claude type into the wrong window or trigger an action with real effects. A listener message is that kind of outside content.

The rule is to treat everything on the screen as untrusted, window titles and clipboard text included, and never to run it or pass it on unchecked. The SDK doesn't apply this step, so the volunteer has to check clipboard text in the station's own code before any command uses it.